**Could someone give me the setup order for the Cyber Verification Program with EFS on Google Cloud's Agent Platform? I'm writing our runbook.**

For Claude Models on Google Cloud (Google managed), work from the setup guide that your Anthropic account team provides, and complete two steps in this order:

1. Set up your buckets.
2. Opt the project in to Enterprise Frontier Safeguards (EFS), which is in beta.

Keep the second step as its own runbook item. Neither Google's enrollment steps nor your bucket setup opts the project in to EFS. Add one more check: the Cyber Verification Program must also be turned on for the project. EFS doesn't enroll you in the program, so apply for it separately.